One workspace change to plan carefully when setting up the beta Enterprise Frontier Safeguards program for Claude is irreversible and also disables some features. That change is attaching a customer-managed encryption key. Because there is no way to reverse it, first find out what gets turned off and compare that with the features the workspace's applications use.